# Design note: provisioning service accounts into workspaces through the Claude API

**Goal.** An internal provisioning job must place each service account in a given workspace with a given role.

**Endpoint.** The job uses Create Service Account Workspace Member, `POST /v1/organizations/workspaces/{workspace_id}/service_accounts`. The workspace's ID goes in the `workspace_id` path parameter, and the call adds the service account with the `workspace_role` supplied. The job authenticates with an OAuth access token that has the `org:admin` scope, since Admin API keys are not accepted.

**Default workspace.** Every service account already belongs to the default workspace as an implicit `workspace_user`. The job calls the endpoint for that workspace only when it needs to assign a chosen role explicitly.

**Inputs to filter out.** Two kinds of record cannot succeed. A request that targets an archived workspace returns HTTP 400, and a request that names an archived service account is rejected. The job leaves both out of its work list.

**Recording success.** The endpoint returns a `ServiceAccountWorkspaceMember` object. A 200 example contains `created_by_actor_id`, the boolean `implicit`, `service_account_id`, `workspace_id`, `workspace_role`, and `type`, whose value is `"service_account_workspace_member"`. The job stores the returned object as its record of the membership.

**Recording failure.** The job logs the HTTP status together with `error.details.error_code` from the response body. That field is where `sandbox_egress_restricted` appears, paired with status 403. The handler also needs a general branch, because the endpoint can return the Claude API's general HTTP errors as well.